Evan Dreyer, organizer of the Tahoe Lead Removal Project, said: "Claude enabled me to conduct almost all our research by analyzing Bell's historical papers on submarine telephone lines." He called Claude's Projects feature key, since it let him upload multiple papers and compare, crosscheck and demonstrate how Bell Labs thinking changed over time. Dreyer then used Claude's Artifacts feature to present an objective analysis of the work on the project's website.